Noah's repository has chatty pull request threads. After wiring Claude to respond to comments, he sees a job start for every "thanks" and "looks good," even though Claude stays silent on them. He wants those idle jobs gone.

His Claude Code GitHub Action workflow is missing a job-level condition. Adding an `if` line keeps runners, the machines that execute the job, from starting on comments that don't mention `@claude`:

```yaml
jobs:
  claude:
    if: contains(github.event.comment.body, '@claude')
    runs-on: ubuntu-latest
```

Claude stayed silent before because the Action also checks the trigger phrase itself before responding. The two checks work at different points. The `if` condition stops the job from starting at all, while the Action's own check happens inside a job that is already running. With the condition in place, only comments containing `@claude` start a runner.